A data analyst set up command sandboxing on his Windows workstation weeks ago, cannot remember whether the setup finished, and wonders if running it again will break something.

Anthropic Sandbox Runtime (srt), whose Windows support is alpha, is set up with one command per machine:

```powershell
npx @anthropic-ai/sandbox-runtime windows-install
```

He does not need to open an administrator terminal first, because the command elevates itself and shows a single UAC prompt. It is idempotent, meaning that repeating it is safe. A second run rotates the password of `srt-sandbox`, the dedicated local account that sandboxed commands run under, and reconciles the Windows Filtering Platform (WFP) filter set that fences that account's network traffic.